**Q: I'm building a dashboard on the Claude Agent SDK for TypeScript with agent teams turned on. When a task gets assigned or started, how can I tell what it's still waiting on? And can I see results from nested subagents?**

Version 0.3.353 of the Claude Agent SDK for TypeScript covered both needs. It added an optional `openBlockers` field to the TaskUpdate tool's `tool_use_result`. With agent teams on, `openBlockers` lists the IDs of unfinished tasks that block the task the TaskUpdate call assigned or started. The field is optional, so your dashboard should handle results that lack it.

For nesting, the same version added `tool_use_result` to the result of a subagent that another subagent started.